**When to spend eval repeats on top Claude tiers at low effort**

Putting eval repeats on the low-effort cells of the most capable Claude model tiers makes sense when the cheapest acceptable configuration is likely to sit there. In an eval-driven cost-reduction search, three traits point to that area of the model × effort grid: output makes up a large share of tokens, tasks take several turns, and the workload responds to the effort setting. The round-0 diagnostic is the early check that reveals this profile.